The Messages API can call an MCP server behind an Anthropic MCP tunnel. The request carries the header `anthropic-beta: mcp-client-2025-11-20`, an `mcp_servers` entry and an `mcp_toolset` tool naming that server. The URL's host is `<subdomain>.<tunnel-domain>` and its path is whatever the upstream serves. The API key should be for the workspace the tunnel was created in.

```bash
curl https://api.anthropic.com/v1/messages \
  -H "Content-Type: application/json" \
  -H "x-api-key: $ANTHROPIC_API_KEY" \
  -H "anthropic-version: 2023-06-01" \
  -H "anthropic-beta: mcp-client-2025-11-20" \
  -d "{
    \"model\": \"claude-opus-4-7\",
    \"max_tokens\": 1024,
    \"mcp_servers\": [{\"type\": \"url\", \"name\": \"echo\", \"url\": \"https://echo.${TUNNEL_DOMAIN}/mcp\"}],
    \"tools\": [{\"type\": \"mcp_toolset\", \"mcp_server_name\": \"echo\"}],
    \"messages\": [{\"role\": \"user\", \"content\": \"call hello with name=tunnel\"}]
  }"
```